**Avoiding a plugin outage during scanning**

Members of a Claude Enterprise organization with content scanning enabled can find a plugin missing right after an API upload. On an unpinned organization-owned plugin, the upload is normally served at once, without holding for its scan, and there is no fallback to the previous version. Access returns only when `content_scan` shows `completed` with `pass` or `warn`. To prevent the gap, fix the plugin to its current version through the Plugins API before uploading. That step is called pinning, and it cannot be reversed.